Asked to prepare the materials for a recurring review of an experimental drug's safety, a pharmacovigilance analyst wonders whether one trial's data is enough. It is not, according to the FDA Draft Guidance for Industry "Safety Assessment for IND Safety Reporting," quoted in the protocol template of the clinical-trial-protocol skill in Anthropic's anthropics/healthcare repository. The reviewing body is the safety assessment committee, a sponsor-chosen group that reviews safety information for Investigational New Drug (IND) safety reporting. The draft guidance says this committee should oversee the drug's evolving safety profile by evaluating, at appropriate intervals, the cumulative serious adverse events from all of the trials in the development program. It should also evaluate other available important safety information, such as findings from epidemiological studies and from animal or in vitro testing. The analyst therefore gathers both kinds of material.